A startup's operations lead edits the company's Claude Code rules in the claude.ai console, then messages colleagues one by one to ask whether the change arrived. One says it didn't, and nobody knows why.

Claude Code has tools for checking server-managed settings, the configuration it fetches from Anthropic's servers for Teams and Enterprise organizations. To debug delivery, the affected colleague runs Claude Code with a debug log, replacing `<path>` with a file location:

```
claude --debug-file <path>
```

Searching that log for `Remote settings` finds the relevant lines.

For future edits, the operations lead should validate the payload change on a test machine before rolling it out to the organization:

```
claude doctor
```

This command is one of the places where Claude Code reports a failed settings load, along with the startup notice and `/status`.